Marcus tests web apps on a Windows laptop and lives in PowerShell. A colleague on Linux sent him an `export` line for configuring Claude Code, but that syntax belongs to a different shell.

PowerShell assigns environment variables through `$env:`. Marcus sets the value and then launches Claude Code in the same window:

```powershell
$env:API_TIMEOUT_MS = "1200000"
claude
```

This covers the current terminal session only. Retyping it each morning gets old, so he stores the value for all future sessions with one command:

```powershell
[Environment]::SetEnvironmentVariable("API_TIMEOUT_MS", "1200000", "User")
```

After running that, Marcus has to open a new terminal before starting `claude`. Other Claude Code environment variables follow the same pattern, with the name and value swapped in.